**Getting comparable eval results from sessions alone**

For results across test cases to be comparable, each case gets its own session and all of them pin the same agent `version`. Cost for a case is read from that session's `usage`, and quality is read from `outcome_evaluations[]`, which holds an explanation and a verdict like `needs_revision` or `satisfied`. Those verdicts come from the Outcome grader checking the rubric. The launch-your-agent skill describes this as how evals run on Claude Managed Agents without a dedicated eval product.